**Q: My teammate left a comment on my bitbucket.org pull request, and Claude never touched it while `/ship` was running. Doesn't it handle every comment?**

Not always. After `/ship` opens and reviews a pull request, Claude Code starts a watch, in which Claude keeps checking the pull request and works on things like failing checks and reviewers' comments. On bitbucket.org and on Azure DevOps, however, Claude can skip comments from teammates, which may be what happened to this one.

If the repository is private, you have the option to allow teammates' comments. Check whether your bitbucket.org repository is private, since that is the condition under which you can allow them.